**The failure notice that appears after a minute**

A garden designer uses Kenji's planting-plan MCP App in Claude. She clicks a button to ask for companion plants and steps away to take a call. When she returns, the app says "Message not sent", yet Claude still has her request.

Kenji's error text is what needs fixing. The promise returned by `app.sendMessage` rejects when the MCP Apps SDK stops waiting, which happens after 60 seconds by default. That rejection doesn't prove the message was lost, because Claude can still have it after that time. The view, one rendered instance of the app's UI in Claude, shouldn't tell the user that the message wasn't sent. In the `catch` block of his TypeScript click handler, Kenji switches to wording that claims only what he knows, "The request couldn't be confirmed.", and he keeps the button usable.